An event planner on a Pro plan will spend a week at a venue with only her phone and a borrowed browser, and she assumes she must wait until she is back at her desk to delegate work to Claude. Much of Claude Cowork works the same on desktop, web, and mobile. On all three she can start, steer, and review tasks, resume a session started on another surface, use connectors, use skills and plugins, preview files Claude creates, work with scheduled tasks, and open projects.

She can begin a vendor comparison at claude.ai and redirect it from Claude for iOS or Android. The exceptions involve her own computer. Local files, local connectors, and plugins that include local MCP servers work through the Claude Desktop app, and projects tied to a local folder support Cowork sessions on desktop only.